**Starting fresh with MCP tunnels. Which endpoint, header and scope should my management code use?**

Build against `/v1/tunnels` on the Claude API. On June 22, 2026, the management API for MCP tunnels, a research preview feature, moved there from `/v1/organizations/tunnels` on the Admin API. The new surface used this beta header:

```
anthropic-beta: mcp-tunnels-2026-06-22
```

It also used the `workspace:manage_tunnels` WIF scope. You may come across older examples that still call the Admin API path. That earlier surface remained available only during a migration window, so new code is better pointed at `/v1/tunnels` from the start.